**Decision guide: which lesson of "Model Context Protocol: Advanced Topics" matches your question?**

A developer with a specific question about the Model Context Protocol (MCP) can use the outline of the Claude Academy course "Model Context Protocol: Advanced Topics" to locate the relevant lesson. Two of the course's three parts contain the teaching material, and the third, "Assessment and next steps", contains the quiz and the completion badge.

*Your question is about sampling.* Look in "Core MCP features". The lesson "Sampling" comes first in that part, and "Sampling walkthrough" follows it.

*You want to study log messages or progress updates.* The same part has "Log and progress notifications", paired with "Notifications walkthrough".

*Roots are the topic.* "Roots" and "Roots walkthrough" are the final two entries of "Core MCP features".

*The question concerns message types.* Go to "Transports and communication", whose first lesson is "JSON message types".

*You are studying STDIO.* One lesson title names it: "The STDIO transport", the second of the five lessons in "Transports and communication".

*StreamableHTTP is what you need.* The remaining three lessons of that part address it. "The StreamableHTTP transport" is first, "StreamableHTTP in depth" is second, and "State and the StreamableHTTP transport" is third. A question about state points to that third lesson.

*You want to test what you know.* "Assessment on MCP concepts" is the course's one quiz, with a listed time of 8 minutes. It is placed after all of the lessons, just ahead of the completion badge.